# Worked example: reading the money fields of a spend limit row

The `anthropic_effective_spend_limits` data source in the Anthropic Terraform provider returns rows in `items`. Each row has the read-only attributes `actor`, `amount`, `auto_raise`, `currency`, `period`, `period_to_date_spend`, `scope`, `source` and `spend_limit_id`. Suppose one member has these two illustrative rows:

| `period` | `currency` | `amount` | `period_to_date_spend` |
|---|---|---|---|
| "monthly" | USD | `"50000"` | `"12050.5"` |
| "daily" | USD | `null` | `"0"` |

**Find the unit first.** `currency` is the ISO 4217 code of the organization's billing currency, and it sets the unit for both `amount` and `period_to_date_spend`. Both are expressed in the currency's minor unit, which is cents for USD.

**Convert the limit.** `amount` is the effective limit, written as a non-negative integer decimal string. In the monthly row, `"50000"` cents is $500.00.

**Convert the spend.** `period_to_date_spend` is what the member has spent so far in the current period, as a non-negative decimal string. Metered usage is not rounded to whole cents, so the value may carry fractional minor units up to three decimal places. Here `"12050.5"` is 12,050.5 cents, or $120.505.

**Interpret the daily row.** `period` says which period a row's limit and spend are reported for, and it can be "daily", "monthly" or "weekly". The `null` amount means that no limit applies for the daily period. Each period resolves independently, so another period may still cap the member, as the monthly row does in this case. The daily `"0"` is ambiguous, because the field also reads `"0"` when the spend reading is temporarily unavailable.